`include_inherited=true`, when passed to the Claude API's beta List Slack Workspaces endpoint for Claude Tag, changes what each listed workspace's `settings` contains: it holds what applies in that workspace. If a settings level could not be read, the request does not resolve the settings against it and fails with 503.

```
GET /v1/organizations/claude_tag/slack_workspaces
```